A developer who lists a link in the system prompt may be surprised that the web fetch tool on Claude Platform can't retrieve it. The fix is to put the same link in a user message too. Links face the same refusal when they exist only in text Claude wrote, or only in the output of another server-side tool, for example tool search, the MCP connector or code execution. These limits are part of the tool's URL validation, which exists for security reasons.